The Datadog connector for Claude brings a user's Datadog telemetry into Claude for natural-language work. According to its Claude marketplace listing, it lets users ask questions about their production applications. The listing also says users can identify, visualize and remediate issues in their critical services, so the described scope runs from finding a problem to fixing it.